**Q: I came across something called "Flourish" in the Claude marketplace. What is it for?**

That entry is the Flourish Connector, a plugin listed under the name "Flourish" at claude.com/marketplace/plugins/flourish-studio. Its tagline reads "Turn data into interactive charts you can edit." According to the listing, the connector "turns Claude into a chart-making assistant for real Flourish projects." In other words, the listing presents it as a way to have Claude build charts that exist as projects in your Flourish account, where you can open and edit them afterward. The page includes an "Add to Claude" link for adding the plugin.